# Keeping a Zoom App Authorized After the First Sign-In

The partner-built Zoom plugin in Anthropic's `anthropics/knowledge-work-plugins` repository has a `zoom-apps-sdk` skill with an example of in-client OAuth, in which a user authorizes an app through a popup inside the Zoom client with no browser redirect. Beyond that first authorization, the example handles two later needs: a user whose permissions must grow, and an access token that is about to expire.

**Growing permissions.** Re-authorization uses `zoomSdk.promptAuthorize()`. The example intends it for guest mode users who need to upgrade their authorization, and its code comment says to use it when a user needs to grant additional permissions. The result arrives through the `onAuthorized` listener that also serves the initial authorization, and it is handled the same way.

```javascript
// Use when user needs to grant additional permissions
await zoomSdk.promptAuthorize();

// Same onAuthorized listener fires
zoomSdk.addEventListener('onAuthorized', async (event) => {
  // Handle same as initial authorization
});
```

**Expiring tokens.** Token renewal happens on the backend, in a middleware function named `ensureAuthorized(req, res, next)`. It compares the stored expiry time, `expires_at`, with a point 300000 milliseconds (5 minutes) ahead. A token that expires before that point is renewed through the helper `refreshTokens(req)`, after which the middleware passes control on with `next()`. The test is:

```javascript
// Refresh if expiring within 5 minutes
if (req.session.tokens.expires_at < Date.now() + 300000) {
```

The two mechanisms run in different places. `promptAuthorize()` is a frontend call to the Zoom Apps SDK that asks the user for authorization, while `ensureAuthorized` is server code that works from the tokens already held in `req.session.tokens`.